Sofia, a research programmer at a university whose campus network uses public IPv4 addresses, works inside WSL2. Her `/login` in Claude Code fails with `Claude Code only signs in to <host> from inside its declared network <block> (managed settings), and this machine is connecting from <ip>, outside it`.

The university runs Claude apps gateway and declared its address block in the `gatewayInternalNetworks` managed setting. Claude Code then signs in only from inside that block. A VPN address pool, a container or WSL2 NAT segment, or a network that isn't the organization's can all put a machine outside it.

Sofia runs `/login` from the host OS while on the campus network. If the address shown had also been the university's own public space, an administrator could replace the gateway's entry with a block covering both, up to `/8`.